**Q: An old tutorial told me to always send `files-api-2025-04-14` when uploading files to Claude or referencing them in messages. Is that still mandatory? Does leaving it in hurt?**

It's no longer required. The Files API left beta on the Claude API on August 19, 2026. Calls to the `/v1/files` endpoints work without the `files-api-2025-04-14` beta header, and so do Messages API requests that reference an uploaded file.

Leaving it in won't break your calls, but it does affect the result. A `/v1/files` request that still sends the header keeps working and returns the previous response format, while one sent without it gets the current format. Removing the header therefore changes the responses your code receives, so check your parsing of `/v1/files` responses when you drop it.